**`trajectory/scores.tsv` alongside `results.jsonl`**

`trajectory/scores.tsv` shows how each eval case has moved across every prior round of hill-climbing a Claude-powered app. Its companion, `results.jsonl`, gives the per-case score on every metric. The analyzer subagent, which proposes the next change, receives both, but only their train rows, meaning the rows for cases in the split it is permitted to study. Rows for held-out test cases are left out of what it is given.